**Q: Honest question from a plant manager: why does Claude for Manufacturing bother with a whole skill for consolidating exports? Couldn't it all come through connectors?**

The data-consolidate skill gives its own reason: it says the majority of real manufacturing data does not arrive through a connector but as a file. By its account, a plant already runs scheduled exports out of its MES (manufacturing execution system), historian, inspection system and planning tool, usually into a shared drive for somebody's spreadsheet.

The skill works with that arrangement. It reads the export folder plus whatever live connectors exist, joins everything on identifiers the plant already has, and hands back one dataset in which every unmatched record is explained.